The platform engineer at a travel-booking startup has a ticket that reads "store the Claude workspace's safety data in our own S3 bucket." She wants to split it into ordered subtasks and prefers clicking through a web interface to writing scripts.

Her ticket describes customer-owned storage in Enterprise Frontier Safeguards (EFS, in beta), which keeps a workspace's Sealed Safety Data in the customer's bucket. On Amazon S3 through the Claude Console, the setup has four steps:

1. Update the cloud organization's policies to allow access from select external accounts.
2. Create the bucket and its encryption key.
3. Create the roles that give Anthropic access to the bucket.
4. Connect the bucket in the Claude Console, and test the setup.

The first three create or change things on the startup's cloud side, and the fourth happens in the Console. After the test passes, she can use the bucket in a workspace.